Shell commands that worked in earlier Claude Code versions can be stopped, questioned or refused in 2.1.326. Some Bash commands on macOS now ask or are refused, and some shell commands are stopped by auto mode even though they ran previously. Certain values now produce an error with nothing executed when passed to Code Mode's shell helper, which is written `$`.